The `:errored` branch of a Message Batch result handler in the Claude Ruby SDK deals with requests that failed. When `result.type` is `:errored`, the kind of error is nested two levels down, so the word `error` appears twice in the path: `result.error.error.type`. Printing it next to `entry.custom_id`, the label of the request, shows which request failed and how.

```ruby
case result.type
when :errored
  puts "[#{entry.custom_id}] #{result.error.error.type}"
end
```